Code that reacts to webhooks about a scheduled deployment in Claude Managed Agents (beta) may need to learn whether a trigger attempt yielded a session or an error. The run record, which has a `drun_` ID, answers that with a `session_id` or an `error.type`. The handler finds the ID in the `deployment_run.*` event itself, at `data.deployment_run_id`, so it does not have to list runs first. It then calls `GET /v1/deployment_runs/{deployment_run_id}`, the operation known as GetDeploymentRun.